A Workload Identity Federation (WIF) service account, issuer or rule that no longer shows up in a Claude Admin API list may have been archived, since lists omit archived resources unless told otherwise. Archiving only soft-deletes, and repeating it on the same resource still succeeds because it is idempotent. To see those hidden entries, add `include_archived=true` to the list request.